# Worked example: enabling one guild channel for the Claude Code Discord bot

A developer runs the Discord plugin for Claude Code (from anthropics/claude-plugins-official) and wants the bot to work in a single server channel, answering only when someone addresses it. The relevant part of the plugin's `access.json` looks like this:

```json
{
  "groups": {
    "846209781206941736": {
      "requireMention": true,
      "allowFrom": []
    }
  },
  "mentionPatterns": ["^hey claude\\b"]
}
```

**Reading `groups`.** This object names every guild channel in which the bot is active. The key `846209781206941736` is the channel's snowflake, Discord's numeric ID for it. Had the object been empty, the bot would handle direct messages only.

**Reading the channel entry.** Two settings belong to each channel. With `requireMention` set to `true`, the bot responds only to @mentions and replies. The channel's own `allowFrom` narrows which senders may trigger the bot. It is empty here, so any member qualifies, although `requireMention` still applies to them.

**Reading `mentionPatterns`.** This top-level array holds regular expressions that count as mentioning the bot, matched without regard to case.

Now consider four messages posted in the channel:

1. "Build is green" contains no mention, so the bot stays quiet.
2. "Hey Claude, check the logs" matches `^hey claude\b` despite its capital letters, and the bot is triggered.
3. A message with an @mention of the bot triggers it.
4. A reply to one of the bot's recent messages triggers it too.

To limit the channel to one person, the developer would put that user's snowflake, such as `"184695080709324800"`, into the channel's `allowFrom`.